**A subagent's MCP task in the cloud**

A subagent's tool call can become an MCP task, a long job that a Model Context Protocol server runs itself, in Claude Code cloud sessions and claude.ai chats that have tasks. The subagent must have been started by the main conversation and must not be a fork. If the task ends within two minutes, the subagent gets the result. For a longer task, the result goes to the main conversation.